**Drafts that sound like you and show their weak spots**

If you want a draft from Claude Cowork to follow your structure and voice, place an example you like in the working folder, where Claude's reference files are kept, and Claude will match it. If you want to know which parts to review first, include the phrase "flag anything you're not confident about" in your prompt. The first practice is adding an example to match, and the second is asking Claude to flag uncertainty.